**Worked Example: A Python Helper That Recommends Fable or Mythos for New Projects**

A platform team wants a function that takes the Claude Fable or Claude Mythos model a developer mentions and returns the Claude API model ID preferred for new work. The answer depends on the version named and on whether the organization is verified, since Claude Mythos 5.2 is limited to verified organizations.

```python
PREFERRED = {
    "claude-fable-5-2": "claude-fable-5-2",
    "claude-fable-5-1": "claude-fable-5-2",
    "claude-fable-5": "claude-fable-5-2",
    "claude-mythos-5-2": "claude-mythos-5-2",
    "claude-mythos-5-1": "claude-mythos-5-2",
    "claude-mythos-5": "claude-fable-5-2",
    "claude-mythos-preview": "claude-mythos-5-2",
}

def for_new_work(model_id: str, verified: bool) -> str:
    choice = PREFERRED[model_id]
    if choice == "claude-mythos-5-2" and not verified:
        return "claude-fable-5-2"
    return choice
```

The first three entries cover the Fable versions that are served: Fable 5.2, the previous Fable 5.1 and the older Fable 5. All of them point to `claude-fable-5-2`, the preferred Fable for new work.

The Mythos entries are less uniform. Mythos 5.1, the previous version, points to `claude-mythos-5-2`. Mythos 5, the older version, points to `claude-fable-5-2`, so `for_new_work("claude-mythos-5", verified=True)` returns the Fable ID even for a verified organization. The preview entry points to Mythos 5.2 because that model succeeds `claude-mythos-preview`.

The `if` statement handles the access limit. With `verified=False`, any result of `claude-mythos-5-2` becomes `claude-fable-5-2`.

The function gives advice for new projects only. Fable 5.1, Fable 5, Mythos 5.1 and Mythos 5 are all still served, so a recommendation that differs from the input does not mean those four models are retired.